An IT administrator gets a message from the application security team: they want to start scanning their repositories with Anthropic's vulnerability-finding product and cannot work out how to switch it on. They ask whether it is something she controls.

Turning it on is indeed an admin task she can handle. Admins can enable Claude Security in the admin console. For the setup steps, Anthropic directs admins to a getting started guide, which she should follow when she enables the product.

Claude Security scans a codebase with Claude Mythos 5.1, validates findings, and suggests patches for review and approval. It is in public beta for Claude Enterprise. The administrator can reply to the security team that the place to enable it is the admin console and that the getting started guide lists what to do.